Sushila builds an expense tool on Managed Agents. Her agent session already exists when an employee uploads a receipt, and she wants that file to be part of the same session. She has been searching for the right URL to call.

The Claude API has a beta endpoint for this, Add Session Resource: `POST /v1/sessions/{session_id}/resources`. The `session_id` path parameter is a string that identifies the session receiving the resource, so she puts her session's ID in the URL and describes the file in the JSON body.

```bash
curl https://api.anthropic.com/v1/sessions/$SESSION_ID/resources \
    -H 'Content-Type: application/json' \
    -H 'anthropic-version: 2026-10-21' \
    -H 'anthropic-beta: managed-agents-2026-04-01' \
    -H "Authorization: Bearer $ANTHROPIC_API_KEY" \
    -d '{"file_id": "file_011CNha8iCJcU1wXNR6q4V8w", "type": "file"}'
```

Here `$SESSION_ID` holds the target session's ID, and `file_id` names a file that was uploaded earlier.